# Design note: a service account inventory table built on the Claude API

The inventory displays the service accounts of one organization. It reads them from `GET /v1/organizations/service_accounts`, part of the Claude API's beta organization API, using an OAuth access token with the `org:admin` scope. An Admin API key cannot be substituted.

**Columns.** The example response shows these fields on a service account object: `id`, `name`, `description`, `type`, `organization_role`, `created_at`, `created_by_actor_id`, `updated_at`, `updated_by_actor_id`, `archived_at` and `archived_by_actor_id`. The table shows `name`, `organization_role` and `created_at`, and a detail view shows the remaining fields.

**Test fixture.** The example account serves as the sample row. Its `name` is `"ci-deploy-bot"`, its `organization_role` is `"admin"`, its `type` is `"service_account"`, and its `id` is `svac_01SDCCSbTxrXDpWc1phhtcfK`, which starts with `svac_`.

**Sort order.** The endpoint orders results by creation time, most recent first. The table keeps that order, so the latest accounts appear at the top with no sorting in the client.

**Archived accounts.** A checkbox labelled "Show archived" maps to the optional boolean query parameter `include_archived`. Unchecked matches the default of false, under which archived service accounts are left out. Checking it sends `include_archived=true`.

**Loading more rows.** A "Load more" button sends the last `next_page` cursor as `page`, and the button disappears once `next_page` is null.